"Where in our code does this happen?" asks the developer of a birdwatching identification helper. She knows that requests to Claude Sonnet 5.5 alter earlier content somewhere, and she has been setting breakpoints at random.

Preserved thinking on the Claude API invalidates `thinking` blocks that come after such an alteration. Running `prefix_diff.py` on the first-break pair, the two requests where a conversation first broke, gives her a map:

```text
system[0] changed at char 78
messages[0] (user) content[0] (text) changed
messages[2] (user) content[1] (text) removed
```

Each printed line is one edit with one site in the harness code. The first says the system prompt differs at character 78. The second says the opening user message changed. The third says a text block vanished from a later user message. Three lines give her three places to find, and each gets its own diff.